**Bash tool config in C# v13: should I delete the `Type` line here too?**

*`BetaManagedAgentsBashToolConfigParamsType` no longer resolves. I figured it's another enum that became a constant, so deleting is the fix, right?*

This one was renamed. The Claude C# SDK v13 (API version `2026-10-21`) turns only required one-value properties into constants. Optional properties, such as `BetaManagedAgentsGlobToolConfigParams.Type`, still have an enum. Two of those surviving enums go by new names:

| v12 name | v13 name |
| --- | --- |
| `BetaManagedAgentsBashToolConfigParamsType` | `Anthropic.Models.Beta.Agents.Type` |
| `BetaPackagesType` | `Anthropic.Models.Beta.Environments.Type` |

So update your reference to `Anthropic.Models.Beta.Agents.Type`. Both new enums are called `Type`, and the namespace is what tells them apart.